**Q: Where do the audio bytes actually come from in a Zoom Linux transcription bot? I can't see how to hand them to my speech-to-text service.**

They arrive in a delegate, a callback class that you write and subscribe. The Zoom plugin's Meeting SDK Linux guide, in Anthropic's knowledge-work-plugins repository, subclasses `IZoomSDKAudioRawDataDelegate` and overrides `onMixedAudioRawDataReceived`. Inside it, `data->GetBuffer()` and `data->GetBufferLen()` give the PCM data and its length, which go to the transcription service:

```cpp
class TranscriptionAudioDelegate : public IZoomSDKAudioRawDataDelegate {
    void onMixedAudioRawDataReceived(AudioRawData* data) override {
        sendToTranscriptionAPI(data->GetBuffer(), data->GetBufferLen());
    }
};

auto* audio_helper = GetAudioRawdataHelper();
audio_helper->subscribe(new TranscriptionAudioDelegate());
```

The subscription goes through `GetAudioRawdataHelper()`, and the guide makes that call once the bot is in the meeting, after the step that starts raw recording.